**Questions on-call staff ask about a leak on a research preview MCP tunnel (Claude Enterprise)**

*The tunnel has a **Beta** badge. Does that tell me which steps to use?*

No. For a research preview tunnel in claude.ai, the banner or token on the tunnel's page decides the steps. The answers below are for a page that says "Use connect tokens for this tunnel" or shows a **Beta token**. An Owner (Owner or Primary Owner) opens that page from **Organization settings > Tunnels**.

*Do I pick the one case that fits best?*

You follow all that fit. There are three: the Beta token could be exposed; a Tunnels API key, cluster, host or Owner's account could be exposed; or anything else could be exposed. A single incident can match more than one of them.

*Can the Owner revoke the Beta token?*

A Beta token comes without **Revoke**. The Owner rotates it, and the tunnel clients that use it are disconnected as a result. The Owner contacts your Anthropic account team as well.

*Our page shows a **Tunnel token** and no banner. What then?*

That happens when the organization doesn't have access to MCP tunnels. A Tunnel token that you can only rotate gets the Beta token steps. One whose value you can show gets the steps for "This is a beta tunnel."

*The exposed item isn't a Beta token, API key, cluster, host or Owner's account. Where do I go?*

Check first whether one of the compromise cases applies. If one does, use the procedure for responding to a compromised MCP tunnel. If none does, use the standard steps for a leaked token, which begin with the Owner revoking it under **Setup tokens** or **Connect tokens**.